**Questions and Answers: Who Can Launch a Startup in 2026, According to Anthropic's Founder's Playbook**

**Does a founder need to know how to code?**
Anthropic's guide "The Founder's Playbook: Building an AI-Native Startup" says that founders who have never written a line of code are shipping production applications today. It presents this as part of the way AI is reshaping how startups are built.

**What does the playbook rank as AI's main effect?**
Above all, it says, AI has leveled the playing field around who can launch a startup or build a product.

**How did that leveling happen?**
The guide points to learning curves. Bringing an idea to life means integrating tools, platforms and systems, and the learning curves for that work were once steep. The playbook argues that AI has eradicated them.

**Were nontechnical founders the only ones held back?**
No. The playbook says that even experienced technical founders faced those steep learning curves.

**What happens to work that needed an engineering team?**
Agentic coding, where AI carries out the coding work, compresses what used to take a team of engineers into something a founder can ship themselves, according to the guide. This supports its claim that a good idea gets founders further than ever in 2026.

**Is a very small company treated as an exception?**
The playbook says the lean 10-person unicorn used to be a scrappy underdog story and has become a deliberate plan of action.